### Doesn't adding a summary step to RAG just burn more context?

*Someone proposed summary indexed documents for our Claude search tool, and it sounds heavier than what we have.*

Summary indexed documents uses less context than traditional retrieval-augmented generation (RAG) methods. In this advanced RAG approach, Claude produces a concise summary of each document in the corpus and then ranks the summaries by relevance to the query. Two benefits over traditional RAG come with it: a more efficient way of ranking documents for retrieval, and lower context usage. Those properties make it a good fit when the job is exploring a large collection of documents.